**Q: I'm writing outbound firewall rules for the servers that host Claude Desktop SSH remote sessions. What must they reach, and what can I block?**

The host must reach your organization's inference endpoint. If you configured an OTLP collector, the host has to reach that too.

Unless you disabled telemetry, the Claude Code engine on the host also reports to the same Anthropic hosts as a local Code session. Those are safe to block: doing so doesn't affect the session.

Handle `downloads.claude.ai` separately, according to the installer on your devices. With the regular installer, devices must reach it. The host downloads the engine from it when it can, and otherwise the device downloads the engine and uploads it to the host.